**Optional keys of `ContextUsageResponse`**

`ContextUsageResponse`, the Python Agent SDK type returned by `get_context_usage()`, marks eight keys as `NotRequired`. Five of them can appear: `autoCompactThreshold`, `slashCommands`, `skills` (skill usage with a frontmatter breakdown), `messageBreakdown` (message tokens by type) and `apiUsage`. The other three, `deferredBuiltinTools`, `systemTools` and `systemPromptSections`, are declared on the type but absent from the response.

```python
autoCompactThreshold: NotRequired[int]
deferredBuiltinTools: NotRequired[list[dict[str, Any]]]
systemTools: NotRequired[list[dict[str, Any]]]
systemPromptSections: NotRequired[list[dict[str, Any]]]
slashCommands: NotRequired[dict[str, Any]]
skills: NotRequired[dict[str, Any]]  # skill usage with frontmatter breakdown
messageBreakdown: NotRequired[dict[str, Any]]  # message tokens by type
apiUsage: NotRequired[dict[str, Any] | None]
```